**Q: One conformance test started failing on our Tier 1 MCP SDK yesterday. Do we lose the tier immediately?**

No. A Model Context Protocol (MCP) SDK may be relegated, meaning moved to a lower tier, when existing conformance tests on its latest stable release fail continuously for 4 weeks. The trigger depends on the starting tier. A Tier 1 SDK can drop to Tier 2 if any conformance test fails for that long, so even your single failure matters once it persists. A Tier 2 SDK can drop to Tier 3 if more than 20% of conformance tests fail. The SDK Working Group decides each relegation.